The head of IT at a medical research institute is asked to let scientists use AI agents for coding, and she wants to know whether revising her policies is worth the effort. Professor Daniel MacArthur of the Garvan Institute, speaking in Anthropic's Q&A about Garvan's adoption of Claude, did not play down the cost. Empowering teams to use agentic tools "isn't easy," he cautioned, and it may require substantial changes to things like IT governance. He paired the warning with a forecast: he expected a massive difference over the next couple of years in the output of research organizations that successfully empower their teams to use agentic tools. That was his prediction, and it applied to organizations that manage the change successfully.